**Does the compliance feed tell me when we first bought a Team or Enterprise plan, and how many seats?**

It does. Anthropic's Compliance API lists activities at `GET /v1/compliance/activities`, and the type you want is `subscription_started`. That activity is written when a new subscription is created, either Team or Enterprise.

Three fields describe the purchase. `plan_type` names the kind of subscription that was started, for example team or enterprise. `seat_count` is the number of seats purchased. `billing_interval` is a string for the billing interval. All three are optional and nullable, so a given record may omit any of them or return `null`. Write your parser to tolerate a missing seat count instead of assuming a number is always there.